`traces.endpoint_url` on the Anthropic Terraform provider's `anthropic_telemetry_destination` resource, the optional full URL for a collector's traces endpoint, treats `null` differently by operation. On create, `null` is the same as leaving the setting out. On update, `null` removes it, and the API then posts traces to the destination's `endpoint_url` with `/v1/traces` appended. A change of `traces.endpoint_url` alone keeps the request headers registered on the destination.